**Production limits for a `memory_20250818` backend**

A backend for `memory_20250818`, the Claude API's client-side memory tool, needs more than a path check before it goes to production. Guarding against path traversal, meaning paths such as `../../etc/passwd` that escape the memory directory, is one safeguard. The backend should also cap the size of individual files and cap the total size of the memory directory. The developer implements the storage, so these limits belong in the developer's code.